The contributor Discord server of the Model Context Protocol (MCP) project has zero tolerance for AI-generated messages. The project's AI Contribution Policy describes the server as home to some of its most productive human-to-human discussions and prohibits AI-generated posts there whether or not AI use is disclosed. Breaking the rule can result in a ban from the `modelcontextprotocol` organization and its community spaces, up to and including a permanent ban.